**"Approve" and "Request changes"**

"Approve" and "Request changes" are the two buttons that end the review of a skill or plugin submission in a Claude Team or Enterprise organization. "Approve" publishes the item. "Request changes" comes with a note that the reviewer adds for the person who submitted it. Before clicking, the reviewer chooses how the item is offered and who gets it, either everyone or specific groups. The offering that the submitter proposed is already selected, and the reviewer can change it.